`evaluation.evaluated_permission` is an object that appears on Claude Managed Agents tool-use events evaluated under the `auto` policy, where the server judges each call. Its `type` always equals the event's top-level `evaluated_permission` string. For `ask` and `deny` outcomes it also holds a `reason_code`.

```json
{
  "evaluated_permission": "ask",
  "evaluation": {
    "type": "auto",
    "evaluated_permission": { "type": "ask", "reason_code": "indeterminate" }
  }
}
```

In this excerpt both places say `ask`, and only the nested object gives the reason.